**An agent paused only for cleanup, and when to release it**

Some agents end up paused after a self-hosted Claude Managed Agents restore purely to get a session archived or deleted. Release such an agent after the last archive and delete, provided you read the agent list before the restore, didn't note the agent, and didn't archive it. The pause is needed because `running` sessions reject both operations and `idle` ones with a queued message can reject archiving. Interrupting risks another answer to a queued message, so wait for `paused` and retry.